**Q: Zoom Contact Center app, agents switch engagements. What do I set up first?**

Three things, in order, according to the Zoom plugin's recommended pattern in its "Contact Center App Lifecycle and Context Switching" guide (part of Anthropic's knowledge-work-plugins repository). First, configure the SDK with engagement capabilities. Second, query the initial context and status. Third, subscribe to engagement context and status change events. These are the opening steps of a six-step pattern for an app that survives engagement switching, meaning an agent moving between active engagements. The remaining steps deal with storing, loading and clearing state for each engagement. Timing matters for the third step, since the same guide lists subscribing late, after user interaction starts, as a failure mode.